`flume-search` is a component of the Flume plugin for Claude. Its description says to use it when someone wants to buy, source or price ceramic or porcelain floor and wall tile, or vinyl flooring, for any project in the US. Four vinyl types are named: LVT, LVP, SPC and WPC. Requests for tile or vinyl that looks like a photo also fall within its intended use.